`setting_sources` and `permission_mode` are two fields of `ClaudeAgentOptions` in the Claude Agent SDK for Python that are worth setting explicitly. Since `claude-agent-sdk` 0.2, an options object that omits them loads your user and project Claude Code settings, and the CLI picks the permission mode. Passing `setting_sources=[]` and `permission_mode="default"` avoids both behaviors.

```python
from claude_agent_sdk import ClaudeAgentOptions

options = ClaudeAgentOptions(
    model="claude-sonnet-5-5",
    system_prompt="You approve or flag expense submissions.",
    setting_sources=[],
    permission_mode="default",
)
```